`system_and_tools_changed` (kind `multiple`) is the preserved-thinking prefix break on the Claude API in which both `system` and `tools` were re-rendered while the messages were left untouched. A prefix break means the conversation before a replayed `thinking` block differs from what its `signature` recorded. The typical triggers are a connector landing on the second request, or a restart or resume that re-derives both values. The fix is to replay the stored prompt and tool text across restarts and across model switches as well.